**`resume_reason` in the TypeScript Claude Agent SDK**

`resume_reason` was added to assistant, stream-event and result messages in version 0.3.268 of the TypeScript Claude Agent SDK. At that time it was set only on the automatic re-run of a turn that a host restart interrupted, and `user_message_uuid` on such a re-run was changed to name the turn's last user prompt. Version 0.3.269 stamped `resume_reason`, `user_message_uuid` and `user_message_uuids` on a turn's first complete assistant message as well as its first stream event when partial messages are on. Version 0.3.290 extended them to turns that a restarted worker resumes from a permission answer or in-flight tool calls.